Between the first visible characters of a tool call and the execution of its handler lie three stages in the Claude TypeScript SDK's beta tool runner. Fragments stream in through `event.delta.partial_json` on `input_json_delta` deltas as they are produced. The SDK parses the input only once the tool's content block has closed. For a tool made with `betaZodTool`, the Zod schema is applied last, and failing input never reaches `run()`. Tools made with `betaTool()` skip that runtime check. The setting that makes fragments arrive immediately is `eager_input_streaming: true`.